**Q: I'd like to find out which of my team's Datadog monitors are alerting right now. What are my options for listing or searching them over the API?**

The `datadog-api` skill's endpoint reference, in Anthropic's claude-tag-plugins repository, gives four read calls. `GET /api/v1/monitor` lists all monitors and accepts `monitor_tags`, `tags`, `name`, `with_downtimes`, `page`, `page_size` and `group_states`, whose values are `all`, `alert`, `warn` and `no data`. `GET /api/v1/monitor/{id}` fetches one monitor and also takes `group_states`.

Your case fits `GET /api/v1/monitor/search`, a faceted search with a `query` such as `status:alert team:foo`. It also takes `page`, `per_page` and `sort` (for example `status,asc`), and it returns `monitors[]` plus `metadata`. `GET /api/v1/monitor/groups/search` runs the same search per alert group.